Typos worry the lone operations engineer at a ferry line. She is pasting identity-provider URLs into the Claude Console so that a timetable-notice writer can call the Claude API without a stored key, and she would rather not create resources around a bad address.

The **Connect workload** wizard for Workload Identity Federation has an optional check for this. Selecting **Verify issuer** dry-runs the issuer configuration before the wizard creates anything. It confirms that Anthropic can fetch and parse the JWKS, the public keys used to verify the provider's JWT signatures, from the URLs she entered.

A mistyped URL or an unreachable endpoint shows up at this point, while no issuer, service account or federation rule exists yet. URLs that Anthropic fetches must be `https` on port 443, with a public DNS hostname that resolves to public IP addresses.